**Q: Which advisor model should I pair with Claude Fable 5.2 so that my code can still read the advice as plain text? Our eval script scores it today on Claude Opus 4.8.**

No pairing gives you that. The advisor tool, which is in beta, pairs an executor model with an advisor model that supplies advice. A Claude Fable 5.2 executor accepts only Claude Fable 5.2 or Claude Mythos 5.2 as its advisor, and any other choice returns a 400 error. Both accepted advisors return the advice encrypted in an `advisor_redacted_result` block, whose text your client can't read.

Your script works now because a Claude Opus 4.8 executor can use an advisor that answers in plaintext, such as Claude Opus 4.8. Remove the script's dependency on the advice text when you migrate.